**Removing chat from a custom role**

An admin who doesn't want a Claude Enterprise custom role to include chat has to switch it off deliberately while editing the role. Every custom role starts with the Chat capability on, even an older role that predates the capability. Since a member gets a feature when any of their custom roles grants it, another role that still has Chat on keeps chat available to that member.